**Removing objects from a Phished tenant through Claude**

Clearing out items in a Phished tenant from Claude is done with tools whose names begin with `delete-`. Administrators, departments and locations are removed with `delete-administrator`, `delete-department` and `delete-location`. Content goes through `delete-landing-page`, `delete-email-branding-template` and `delete-button-response`. For SMTP profiles and allow/block list entries there are `delete-smtp-profile` and `delete-allow-block-list-entry`, and `delete-activation-report` handles activation reports. These are among the tools of the Phished connector in the Claude Marketplace.